Red squiggles appear in a city council's survey-coding job after the `anthropic` Python SDK 1.x upgrade, yet the job still runs. It submits thousands of resident comments in bulk, each with a low randomness value that the team's written methodology requires.

This is how `messages.batches.create()` treats `temperature`, `top_p` and `top_k`. The keys were dropped from the TypedDict describing each request's `params`, so `pyright` or `mypy` flags them, but at runtime the SDK forwards them without raising. That differs from `messages.create()`, where the keyword is a `TypeError`.

Because the job depends on the value, pins Claude Sonnet 4.6 (which accepts it) and sends API version `2023-06-01`, the key stays in `params`; `extra_body` is not used.

```python
params = {
    "model": "claude-sonnet-4-6",
    "max_tokens": 256,
    "messages": [{"role": "user", "content": comment}],
    "temperature": 0.2,
}
```

Without all three conditions, the key should be deleted.